A support lead runs several phone agents on Speko and wants to know which housekeeping jobs he can ask Claude to do: making new agents, copying them, pushing them live, checking call history and changing their structure.

The Speko plugin's listing names its tools for agents. Among them are these:

```
agents.create
agents.get
agents.delete
agents.deploy
agents.duplicate
agents.calls.list
agents.config_structure.get
agents.graph.get
agents.graph.replace
agents.apply_prompt_fix
agents.apply_stack_fix
```

By their names, `agents.create`, `agents.duplicate` and `agents.deploy` match making, copying and launching an agent, while `agents.calls.list` matches call history. The two `graph` tools read and replace an agent's graph, and the two `apply` tools apply a prompt fix or a stack fix. He connects Speko and describes the task to Claude in ordinary words.